**Q: Claude Enterprise plan: is Anthropic a controller or a processor?**

A Processor. For Claude for Work, which covers both the Team and Enterprise plans, Anthropic acts as a "Processor" of the data that the customer's Users submit, and it does so on behalf of the customer. The customer organization that created the account holds the "Controller" role under Anthropic's Commercial Terms of Service. In practical terms, the Controller gives the instructions for how submitted data can be used, and the Processor handles the data as instructed in order to provide the Claude service. The same answer should not be assumed for Claude Free, Pro or Max, because those consumer plans are dealt with separately.